On call one evening, Femi finds an agent's request for network access left pending, and he is tempted to approve it to get the session moving.

In the `openshell-policy/` demo of Anthropic's `claude-quickstarts` repository, a proposed rule is left pending with `unenforced_rule`, or with `unproven` and `without enforced inspection`, when it names a `protocol` without `enforcement: enforce`, or sets `tls: skip` or `allowed_ips`. Approving it as written backfires: the OpenShell sandbox then no longer proves inside the ceiling, the signed boundary that policies must fit within, and it gets no worker at the session's next work item.

Femi should reject the rule and give a reason, using:

```
openshell rule reject
```

The reason lets the agent propose the rule again, this time with `enforcement: enforce`.